Ravi's platform team has standard settings for logins, encrypted connections, and connection limits on every storage backend. When a developer proposes example code for saving agent conversations externally, Ravi worries that it will open connections with its own settings.

The Claude Agent SDK's reference session store adapters leave that to his team. These adapters, for S3, Redis, and Postgres, mirror session transcripts to an external backend, and each one takes a pre-configured client instance. The developer therefore controls credentials, TLS, region, and pooling. The TypeScript S3 adapter shows the pattern, with the client built by the caller and passed in as `client`:

```typescript
const store = new S3SessionStore({
  bucket,
  prefix: "transcripts",
  client: new S3Client({ region: "us-east-1" }),
});
```

`S3Client` comes from `@aws-sdk/client-s3`, and `bucket` names an S3 bucket the team's AWS account owns. The adapters are copied from the SDK repositories' examples and are not installed as packages.